Claude Code 1.0.48 made two changes affecting the Bash tool and one to Vim mode. Shell snapshots moved from `/tmp` to `~/.claude` for more reliable Bash tool calls. The Bash tool gained progress messages based on the last 5 lines of command output. Vim mode added the c, f/F and t/T commands.